**Q: We run several sandbox environments on Kubernetes, each with its own values file. How do I keep idle sessions' files from being deleted while we roll back self-hosted Claude Managed Agents?**

The setting is `dispatcher.retentionDays`, which controls idle cleanup, the deletion of a session's `/workspace` files after a set idle time. Begin with the new release's sandbox values files and note any value that they give it, since you'll put those numbers back later. Next, set it to `0` in every file that sets it, covering the old release's files as well as the new ones:

```yaml
dispatcher:
  retentionDays: 0
```

With both sets of files changed, cleanup remains off whichever release you start, which matters because a redeploy can end in a restore.